An organization Owner at a record label, Sofia, wants Claude to answer in a Slack channel shared with guest session musicians, and to dig up older studio discussions from across the workspace. She plans to pick the most generous option and expects it to cover both.

It covers only the first. In Claude Tag, the setting **How should Claude work in channels with guests** defaults to **Restrict**, under which Claude refuses. **Channel only** restores replies with channel-only access. **Full access** restores replies with the full access of the scope, meaning the channel, workspace or **Slack** page where the value is set, and only an organization Owner can choose it. Either value applies to every guest channel that scope covers.

Claude can't search the workspace from a channel that includes guests, even under **Full access**. To get search back there, Sofia has to remove the guests.